After an office move, an IT administrator named Priya has to update the network addresses that her organization allows for Claude. She would like a TypeScript script to do it, and she wants the same script to pull in the organization's connectors and the requests people have made for them.

The Anthropic TypeScript SDK has covered these tasks since version 1.19.0 (2026-12-09). That release added support for reading and replacing the IP allowlist, so Priya's script can read the current list and then replace it with one that holds the new addresses. It also added three resources to the Admin API: Connectors, Connector Requests and Connector Request Blocks.

If her organization uses Claude Tag Bundles, version 1.19.0 matters there too, because it added endpoints for Bundle repositories and Bundle plugins. Her project needs 1.19.0 or later for all of these.